Selling a code-migration tool to larger companies, a solo developer keeps hearing the same request: the buyer already has an account with Anthropic and wants the tool's model usage on that bill. Her workaround is a spreadsheet that estimates tokens per buyer and adds a surcharge.

Linked billing fits this case. Anthropic launched it in beta on November 17, 2026, with the beta header `user-profiles-billing-2026-10-01`. It let a developer's customers pay for the Claude usage in the developer's app through their own Claude organization. After a customer links their organization, the developer sets `billing_policy` on each `/v1/messages` or `/v1/chat/completions` request to choose who pays.

One condition limits eligibility: Linked billing works for customers whose organization pays Anthropic directly for API usage. She should confirm that with each buyer before dropping the surcharge.